A bakery chain's allergen-question assistant finishes another eval round, and the finance lead is delighted because the new version seems to cost nothing per run. The developer opens `results.jsonl` and notices that none of the rows carry token counts.

The round belongs to a `/claude-api hillclimb` run, the claude-api skill's loop of running a fixed eval, changing the app and running it again. In that loop, a `$0.00` cost or a `0.0s` latency in a round's row means the eval runner has a bug. The same verdict applies when the fields behind those columns, `usage` and `latency_s`, are missing from the result rows. Such numbers are not results, so the finance lead gets no savings claim from this round. The thing to investigate is the runner that wrote the rows, since `$/run` and `spend` come from `cost_usd`, which depends on each row's `model` and `usage`.